When a Claude marketplace plugin carries the Verified developer tier, Anthropic has verified the identity of the developer behind it. Automations.app holds that status on its listing for a Bing Ads auditing plugin filed in both the Marketing category and the APIs category: Microsoft Ads Optimizer.